**Two fields before the instructions**

A name and a one-sentence description come first, ahead of any branding rules, in the brand example from Anthropic's claude-cookbooks repository. The description says the skill "applies consistent corporate branding and styling to all generated documents including colors, fonts, layouts, and messaging". Both fields are written as YAML frontmatter, fenced above and below by `---` lines, and the Markdown body follows:

```markdown
---
name: applying-brand-guidelines
description: This skill applies consistent corporate branding and styling to all generated documents including colors, fonts, layouts, and messaging
---

# Corporate Brand Guidelines Skill
```

This is how the `SKILL.md` file of `applying-brand-guidelines` opens.